Before any new piece of software enters the stack at the engineering firm where Hannah works as procurement coordinator, she fills in a form with two boxes: is the code open source, and under which license? The developers have asked to run their Claude agents in a self-hosted sandbox using a runtime from NVIDIA, and she needs those answers.

The runtime is NVIDIA OpenShell. According to Anthropic's Claude changelog entry of Sep 28, 2026, OpenShell is open source under the Apache 2.0 license. Hannah can write "yes" in the first box and "Apache 2.0" in the second.

Her form also asks what the software is for. The same entry explains that OpenShell can serve as the runtime for self-hosted sandboxes in Claude Managed Agents, a capability in public beta, controlling what an agent can access and do.